**Q: I've been quoting for twenty years and sometimes take jobs that look marginal on paper. If the intake skill says no-bid, I'm locked out of costing it, aren't I?**

You aren't. In the Claude for Manufacturing plugin, the customer-inquiry-intake skill produces a recommendation, not a verdict, so `quote-build`, the skill that handles costing, proceeds on a `no_bid` if the estimator says to. Your confirmation of the bid/no-bid is the second gate in what the skill calls Chain 1, after the first gate of sending the questions to the customer. It sits after the questions because a sound call often needs them already in flight, but it still comes ahead of every costing step.